The owner of a small bicycle rental business asked his developer a blunt question in mid-2024: could the chat assistant on their site do anything besides talk? He wanted it to work with the booking records and give answers that matched them. The developer pointed to tool use, which Anthropic made generally available for the Claude 3 model family on May 30, 2024. Tool use connects Claude with external tools and APIs. According to Anthropic's announcement, it lets Claude do three things: perform tasks, manipulate data, and provide more dynamic and accurate responses. To get there, the developer would define a toolset for Claude and state requests in natural language, and Claude would then select the appropriate tool for each task.